To keep an LLM from answering an MCP server evaluation question through a straightforward keyword search, the question's author leaves out specific keywords that appear in the target content. Synonyms, paraphrases or related concepts take their place. The LLM should then have to run multiple searches, analyze several related items and extract context before deriving the answer. This is a requirement of the MCP Server Evaluation Guide, which Anthropic publishes in the mcp-builder skill of the anthropics/skills GitHub repository.